**Q: Ops asked me to log remaining requests and the token reset value after every Claude call. We're on PHP. Where do those numbers come from?**

They arrive as HTTP response headers. In the Claude API PHP SDK, make the call through `->raw`, which returns the HTTP response, and read each header with `getHeaderLine()`:

```php
$response = $client->messages->raw->create([
    'model' => 'claude-opus-5-6',
    'maxTokens' => 1024,
    'messages' => [['role' => 'user', 'content' => 'Hello']],
]);

$remaining = $response->getHeaderLine('anthropic-ratelimit-requests-remaining');
$reset = $response->getHeaderLine('anthropic-ratelimit-tokens-reset');
$message = $response->parse();
```

Log `$remaining` and `$reset`. The last line calls `parse()`, which gives the normal message result, so the rest of your code can keep using `$message`. Note that the raw `create()` takes its parameters as one array.